Moneytree's listing in the Claude marketplace includes an investment use titled "Make the most of your investments". As the listing describes it, the plugin works in two steps here: a user first sees how their portfolio is performing, and then explores how rebalancing that portfolio could change their risk and return.